**numpy 2.0 issues with scvi-tools**

"numpy 2.0 issues" is an entry among the known compatibility issues in the scvi-tools environment setup reference of the bio-research plugin, which lives in the GitHub repository anthropics/knowledge-work-plugins. The reference gives the affected versions as early 2024 builds. Its solution is to install a numpy release below 2.0 in the environment, using this command:

```bash
pip install numpy<2.0
```